# Social Studies compared with the other subjects in `k12-lesson-differentiation`

The `k12-lesson-differentiation` skill in Anthropic's k12-teacher-skills repository gives Claude a separate sequence of Learning Commons Knowledge Graph (KG) calls for each subject, used when the KG connector is available. Two points show where Social Studies stands among the subjects: the state argument and the source of progressions.

| Subject | `jurisdiction` (the U.S. state) | `find_standards_progression_from_standard` |
|---|---|---|
| Mathematics | Passed when the state is known | Called in both directions |
| ELA | Passed when the state is known | Returns no data; not called |
| Science | Passed when the state is known | Returns no data; not called |
| Social Studies | Required | Returns no data; not called |

**The state argument.** All four subjects resolve their standard through `find_standard_statement`, searching by code when the source lesson names one. A Social Studies lookup must send `jurisdiction="<state>"` alongside `academicSubject="Social Studies"`, since the KG has no standards for that subject under `Multi-State`.

**Progressions.** A progression links a standard to the prerequisite before it and the forward standard after it. With the progression tool empty for social studies, the skill has Claude draw those neighbors from what it knows of the state's vertical alignment, for example the standards of adjacent grades in the same strand. ELA uses a similar substitute but relies on CCSS vertical alignment, and Science identifies its progression from lesson materials or KG data.

**Disclosure.** A Social Studies teacher plan built on a retrieved standard states this split in its footer: "Standard text retrieved from the Learning Commons KG. Prerequisite and forward standard grounding reflects [state] standards vertical alignment."